# Timeline: Before, During, and After a Claude Tag Bundle Attachment

Attaching a Bundle, a named set of access for Claude, to a Slack channel is a single call in the Claude Tag API (beta, Claude Enterprise organizations only). The steps below use the Python SDK and a key with the `write:claude_tag` scope.

**Before the call.** The channel has to be set up already. Until then it has no `slch_` ID to send, and the attach request does not perform setup. Check the audience as well: members can use a channel's Bundles through Claude, so sensitive Bundles go on private channels only.

**The call.** Pass the Bundle's ID first, then describe the destination:

```python
import anthropic

client = anthropic.Anthropic()

target = client.beta.organization.claude_tag.bundles.targets.create(
    "capp_011CZkZjLP1cWxj5EtMmdgbq",
    target={
        "type": "slack_channel",
        "slack_channel_id": "slch_011CZkZmRt4vNq8sHbYw2KdX",
    },
)

print(target.id)
```

The same method handles a workspace when the target is `{"type": "slack_workspace", "slack_workspace_id": "slws_..."}`, and that form reaches public channels too.

**The reply.** The response is the attachment itself, known as a Bundle target:

```json
{
  "type": "slack_channel",
  "id": "btgt_011CZkZpBv9yQd6wKhAr8MnU1CZkZwPd5fSj8tMxUr3ZcH",
  "slack_channel_id": "slch_011CZkZmRt4vNq8sHbYw2KdX",
  "created_at": "2026-10-19T16:21:44Z"
}
```

Save `id` beside the Bundle's ID, because detaching requires both values.

**In Slack.** Claude Tag informs sessions already running in the channel that their access changed. After a workspace attachment, running sessions in the workspace get the same notice.

**On a later run.** If the script executes again with the same Bundle and channel, the response is the Bundle target that already exists.